**Will my screen reader tell me whether an admin action worked?**

*I use a screen reader and the keyboard only. In the Claude for Government Admin Console I remember revoking a key, hearing nothing, and losing my place on the page. Has this improved?*

It has. Claude for Government release 2026.08.28.1 improved screen reader and keyboard support in the Admin Console. Actions such as revoking a key or saving seats began announcing their result, and keyboard focus started returning to the control you used instead of being lost. That release also covered part of sign-in: the page that an emailed sign-in link opens began announcing its result to screen readers.